**Q: I assumed the `auto` permission policy in Claude Managed Agents meant every tool call runs automatically with no input from me. Can my Java app just start the session and ignore it?**

That assumption is mistaken. Under `auto`, a tool call can pause and wait for your approval. The answer comes from your application, in the event loop that streams the session's events, so that loop must be ready to respond to a paused call with `allow` or `deny`.

This applies to an agent whose toolset builder includes the following (Java SDK 2.63.0 or later):

```java
.defaultConfig(BetaManagedAgentsAgentToolsetDefaultConfigParams.builder()
    .permissionPolicy(BetaManagedAgentsAutoPolicy.builder().build())
    .build())
```

Open the event stream before you send the user message, since the stream delivers only events that happen after it opens. For runs that nobody is watching, have the loop answer `deny`.